**Scoring a research answer that lists several items**

To turn a multi-item answer into precision, recall and F1, a scorer needs two things: which expected items the answer contains, and which items it added that are not in the correct set. For DeepSearchQA-style questions run through the Messages API, the Claude Cookbook gets both from a judge model that is shown the question, the gold answer and the final answer taken from the `<result>` tag. This arrangement is called a model-as-judge F1 grader, and the cookbook's Python harness uses `claude-opus-4-6` as the judge.